# Decision guide: which deployment settings to set and which to omit

Many nested attributes of the `anthropic_beta_deployment` resource in the Anthropic Terraform provider are optional. This guide covers those under `resources` and `budget`.

**What should be attached to the container?** The `resources` attribute offers three optional kinds: `file`, `github_repository` and `memory_store`. A previously uploaded file is identified by `file.file_id`, and a repository by `github_repository.url`, its GitHub URL.

**Is the default location acceptable?** Files and repositories each accept `mount_path`, the mount path in the container. Set it to override these defaults:

| Attribute | Default `mount_path` |
|---|---|
| `resources.file` | `/mnt/session/uploads/<file_id>` |
| `resources.github_repository` | `/workspace/<repo-name>` |

**Is the repository private?** If so, `authorization_token_wo` is required. It is the GitHub authorization token used for the clone, held in a sensitive, write-only string that Terraform keeps out of state and plan output (setting it needs Terraform 1.11 or later). For a public repository the token is optional.

**Is the default branch the right code?** Omit `checkout` to get the repository's default branch. Otherwise, `checkout` selects through its nested `branch` attribute, whose `name` is the branch name, or through `commit`, whose `sha` is a full commit SHA.

**Should sessions have a cost ceiling?** A `budget` must contain `limit`, and the optional `limit.max_list_cost` is the most list cost that a session may accrue. An organization with a negotiated discount should note that list price is used regardless, so the cap fires at or before the actual charge.